**Agent Proxy and self-hosted Agent Proxy (Claude Tag)**

Agent Proxy, the Claude Tag network layer that injects credentials into Claude's outbound requests, is run by Anthropic for Anthropic-hosted environments. An environment is the sandboxed compute configuration a session runs in. A self-hosted Agent Proxy has a similar name but is a separate thing: an organization runs it in its own network.